**Support reply: "My finished run shows 1,040 threads. Isn't the limit 1,000?"**

Thanks for the report. A count above 1,000 is possible in Claude Managed Agents dynamic workflows (beta, header `managed-agents-2026-04-01`), and it doesn't mean that a limit failed.

The figure of 1,000 applies to agents that the workflow starts over the whole life of a workflow run, which is one execution of the program your agent wrote. It doesn't count threads. The server can run a failed agent again on a new thread, so one agent may account for more than one thread. The session's child-thread limit didn't apply either, because a run's threads are exempt from it.

These are the four listed limits and what each one does:

| Limit | Value | Effect |
| --- | --- | --- |
| Agents started per run | 1,000 | The run ends with `thread_limit_error` when the workflow asks for more |
| Threads working at once in a run | 64, not guaranteed by the API | Nothing ends; no new thread is created until one finishes |
| Run lifetime | 24 hours by default, or what the agent sets | The run ends with `timeout_error` |
| Runs open at once in a session | 10 by default | The server refuses to start another |

You also asked whether you can still total the tokens now that the run is over. You can, because the session's thread list includes archived threads, shown with status `terminated`. Keep the threads that carry the run's `workflow_run_id`, skip any with no `usage`, and add the token counts. Pass each response's `next_page` as `page` until it is `null` or missing, so that no thread is left out.